`max_content_tokens` has no effect on a PDF retrieved by Claude's web fetch tool. The parameter truncates text content only, and a PDF counts as binary content. What constrains a fetched PDF instead are the request's PDF page and size limits. When the file would take the request past one of them, the `web_fetch_tool_result` block holds an error whose code is `content_too_large`.